**First week with the Claude API. I wanted to turn thinking off on Claude Fable 5.2, start its reply for it, and force a specific tool. Which of these can I do?**

None of the three. On `claude-fable-5-2`, thinking is always on, and effort defaults to `high`. Prefill (writing the opening of the model's reply yourself) is unsupported, as are sampling parameters. A forced `tool_choice` returns a 400. Your code also has to handle a `refusal` stop reason.

These behaviors carry over from Claude Fable 5.1, along with the tokenizer, the 512-token minimum for prompt caching, the 1M context window and 128K max output. The Python SDK can confirm the limits live:

```python
m = client.models.retrieve("claude-fable-5-2")
m.max_input_tokens   # context window (int)
m.max_tokens         # max output tokens (int)
```